Whenever a freelancer uploads a draft, a grant-writing service opens an assistant run and then makes a second request just to say what to do. Claude Managed Agents can merge those steps: the optional `initial_events` array on session creation holds events to send at creation, processed in order. In the Python SDK:

```python
session = client.beta.sessions.create(
    agent=AGENT_ID,
    environment_id=ENVIRONMENT_ID,
    initial_events=[
        {"type": "user.message", "content": [{"type": "text", "text": "Critique the draft proposal."}]},
    ],
)
```

A non-empty list creates the session directly in `running`, never passing through `idle`, so check `status` on the response instead of waiting for a transition. Only `user.message` and `user.define_outcome` are accepted, up to 50 events. If any event fails validation, no session is created. The events are not echoed in the response; `sessions.events.list(session.id)` reads them back.